A code migration tool asks Claude to write out one very long converted file. When the output was cut off, the team's workaround concatenated the first piece with a second response and tried to detect overlapping lines at the seam.

Resumable Messages, a beta on the Claude API (header `resumption-2026-10-08`), removes the seam. A paused response leaves the unfinished block out of `content` and returns a resumption token. The tool sends the complete blocks and the token in the next request. When the interrupted block completes, it arrives in `content` with all of its output from every request, the part from before the pause and the new part together. The client never joins two parts of a block, so the overlap detection can be deleted. A block that is still unfinished at a later pause stays out of `content` again, and the tool resumes with the new token.